# Annotated diff: one TypeScript file, before and after

This diff moves a research agent to `@anthropic-ai/sdk` 1.0.0, the first TypeScript SDK version that uses Claude API version `2026-10-21`. The file lists models with a beta header and then starts a tool runner that compacts, meaning summarizes, its conversation at a token threshold.

```diff
-const page = await client.models.list({ betas: [beta] });
+const page = await client.beta.models.list({ betas: [beta] });

 const runner = client.beta.messages.toolRunner({
   // ...
-  compactionControl: { enabled: true, contextTokenThreshold: 100_000 }
+  betas: ["compact-2026-01-12"],
+  context_management: {
+    edits: [{ type: "compact_20260112", trigger: { type: "input_tokens", value: 100_000 } }]
+  }
 });
```

**First hunk.** `Anthropic.ModelListParams` and `Anthropic.ModelRetrieveParams` have no `betas` property anymore, so the listing goes through `client.beta.models`. The argument object is unchanged. Ports of this file make the matching move: `client.beta.models.list(betas=[beta])` in Python, `client.beta.models.list(betas: [beta])` in Ruby, and `$client->beta->models->list(betas: [$beta])` in PHP. Their non-beta parameter types lose `betas` too, such as `anthropic.types.ModelListParams` in Python.

**Second hunk, removed line.** `compactionControl` is not part of the tool runner's parameters type, and TypeScript reports it as an unknown property. Any import from `@anthropic-ai/sdk/lib/tools/CompactionControl` must also be deleted, since that module no longer exists.

**Second hunk, added lines.** Automatic server-side compaction is a beta feature and takes two pieces: the `compact-2026-01-12` entry in `betas` and the `compact_20260112` edit in `context_management`. The figure from `contextTokenThreshold` becomes the `value` of an `input_tokens` trigger. The value 100,000 carries over as is, because it clears the minimum of 50,000 tokens.